**Porting a Bedrock integration whose address is already decided**

A construction firm's daily site-log summarizer is being rewritten in TypeScript. The infrastructure notes say that the existing job calls Claude on Amazon Bedrock through `InvokeModel` at `bedrock-runtime`, and the rewrite has to keep that path. The developer installs the Bedrock package and finds two similarly named clients in it.

```bash
npm install @anthropic-ai/bedrock-sdk
```

The endpoint settles the choice. `AnthropicBedrock` is the client for the `InvokeModel` API on the `bedrock-runtime` endpoint, so it is the one this rewrite uses. `AnthropicBedrockMantle` is the client for the `bedrock-mantle` endpoint. Should the firm later point the summarizer at `bedrock-mantle`, the developer would switch to `AnthropicBedrockMantle` without adding a package, because `@anthropic-ai/bedrock-sdk` provides both.